Pricing for Enterprise Frontier Safeguards (EFS), the Claude Platform beta, has no Anthropic component: Anthropic doesn't charge for it. The expenses arise at the customer's cloud provider, which hosts the Amazon S3 or Google Cloud Storage bucket. That provider bills for storage, reads, writes and key operations, and adds any network transfer that applies.